The `crm-autopilot` skill in Anthropic's Small Business plugin writes to HubSpot deals under two conditions: it must be on its cleanup path, and the user must have approved the change. Three deal fields are eligible, `hs_next_step`, `closedate` and `amount`. For each, the skill proposes an update and writes it only with explicit user approval. It can also propose adding missing deal participants as associated contacts, and it writes those associations only once approved.